**Where can Managed Agents use adaptive thinking?**

*Choosing a cloud for an agent project. I assumed both AWS routes, Bedrock and Claude Platform on AWS, were interchangeable for this.*

They differ. Adaptive thinking, where Claude sets its own reasoning depth on each request, is available through both the Messages API and Managed Agents on these platforms:

- Claude API
- Claude Platform on AWS
- Claude Models on Google Cloud (Anthropic managed)

Amazon Bedrock and Amazon Bedrock (bedrock-runtime) list the feature for the Messages API only. Among the AWS options, then, Claude Platform on AWS is the one that pairs adaptive thinking with Managed Agents. The supported models also vary by platform, so confirm that yours is covered on the platform you pick.